Charvis is a review agent in the operations group of ABC Legal, a U.S.-based legal document delivery company that runs Claude Managed Agents. It checks completed service jobs, and Anthropic's August 2026 customer story reported that it agreed with the compliance team about 98% of the time. Another agent, the Service-Overdue-Nudger, works the tier-1 layer of ABC Legal's operational backlogs, meaning the repetitive first pass a person would otherwise do, and drafts tiered daily outreach messages for human approval.